**Q: A teammate says that getting the `request-id` header means dropping the Anthropic Python SDK and calling the Claude API with my own HTTP code. True?**

No, the SDK exposes the raw HTTP response. Call the method through the `.with_raw_response` property, which is available on a resource such as `messages` and on the client. The returned object gives you headers and other metadata, and its `.parse()` method produces the object that `messages.create()` would have returned.

```python
from anthropic import Anthropic

client = Anthropic()

response = client.messages.with_raw_response.create(
    model="claude-opus-5-6",
    max_tokens=1024,
    messages=[{"role": "user", "content": "Hello, Claude"}],
)

print(response.headers.get("request-id"))
message = response.parse()
print(message.content)
```

One request gives you both the header and the parsed message.